**Is the memory that comes out of a Claude Managed Agents dream some special resource that I have to "apply" or merge back into the original?**

No merge step is involved. A completed dream (research preview) yields an ordinary memory store in your workspace, and it never deletes or modifies its inputs. Review the result with the Memory Stores API or in the Claude Console.

If you like it, attach it to future sessions, replacing the input store or alongside it. In Python, with `output_store_id` taken from the dream's `outputs`:

```python
session = client.beta.sessions.create(
    agent=agent_id,
    environment_id=environment_id,
    resources=[
        {"type": "memory_store", "memory_store_id": output_store_id},
    ],
)
```

Otherwise, discard it by deleting or archiving the store.